Thirteen Claude 5-series models, plus `claude-mythos-preview`, can use tools on remote Model Context Protocol (MCP) servers straight from the Messages API. Ordered by version number, they are `claude-opus-5`, `claude-sonnet-5`, `claude-fable-5` and `claude-mythos-5`; `claude-fable-5-1` and `claude-mythos-5-1`; `claude-fable-5-2` and `claude-mythos-5-2`; `claude-opus-5-5`, `claude-sonnet-5-5` and `claude-haiku-5-5`; and `claude-opus-5-6` and `claude-sonnet-5-6`. The feature that supports them is the MCP connector, which is in beta.